**Do we need to roll out a plugin to everyone's laptop so that Claude Code and claude.ai call our scanner for Inference hooks?**

No. With Inference hooks, a Claude Enterprise feature, Anthropic makes the call, so nothing is installed on user devices. After a governed request leaves the client and before the model runs, Anthropic sends an HTTPS `POST` carrying the conversation transcript to your AI security server, an HTTPS service run by your organization or its security vendor. Anthropic then waits for an `allow` or `deny` verdict, up to the timeout you configure (5 seconds by default). Once your organization generates its signing secret, each request is signed according to the Standard Webhooks specification, which lets your server confirm that Anthropic sent it.